**`safeguards-data/slab/` and `slab/`: what new objects show**

`safeguards-data/slab/` and `slab/` are the prefixes to watch in a customer-owned Amazon S3 bucket after you attach it to a workspace under Enterprise Frontier Safeguards (EFS, in beta). New objects there confirm that the attach has taken effect. Anthropic's servers don't all pick up the change at once, so send only test requests with no sensitive data until 10 minutes after the first new object arrives. If another workspace already sends data to the bucket, new objects confirm nothing about this attach. Ask your Anthropic account team before sending real traffic.